Rafael administers Claude Enterprise for an architecture firm and is writing a one-page summary of the studio leads' role. His export mixes rows such as `chat` with others that start with `permission_`, and he cannot tell how to group them.

These rows come from the Claude API's List RBAC Role Permissions endpoint, `GET /v1/organizations/rbac_roles/{rbac_role_id}/permissions`, where the vocabulary of a permission's `action` follows its resource. When `resource.type` is `organization`, the `action` is one of three kinds:

- a product-feature entitlement, for example `chat`
- an admin-panel permission entitlement, matching `permission_*`
- a blanket capability-access mode, `capability_access_all` or `capability_access_all_ga`, which covers many product features in one row

Rafael sorts his organization rows under those three headings. Connector resources use a different set of actions. The RBAC Roles API is limited to Claude Enterprise organizations.